Before a setup session, a privacy program manager wants to gather whatever files she will be asked for, so that she isn't searching the shared drive mid-conversation.

For the privacy-legal plugin in Anthropic's claude-for-legal repository, she needs three. Part 4 of the cold-start interview, "Seed documents", takes 3-4 minutes and asks for:

1. The current privacy policy, meaning the public one.
2. The standard data processing agreement (DPA) template that the team pushes on customers or vendors.
3. One privacy impact assessment (PIA) she is happy with.

The interview explains the request this way: "They'll tell me how you actually work." The policy shows what the company has committed to. The DPA template is the stated playbook, which Claude compares with her interview answers. The PIA shows the team's house style. The policy can be supplied as a URL or a file, and Claude reads all three documents.